**Questions about roster entries in Claude Managed Agents (beta)**

In a multiagent session, a coordinator agent delegates to the agents on its roster. With the `multiagent_20261001` type, which Amazon Bedrock does not accept, the roster is the `subagents.predefined_agents` list.

*What is the shortest way to list a stored agent?*
Write its ID as a plain string, for instance `"agent_abc123"`. That shorthand refers to the agent's latest version.

*How do I hold a member at one version?*
Use the object form, `{type: "agent", id, version?}`, and supply `version`. The entry `{"type": "agent", "id": test_writer.id, "version": 4}` fixes the test-writing agent at version 4. If `version` is left out, the reference is pinned to whichever version was latest when the coordinator was saved.

*Can the coordinator split a job among clones of itself?*
Yes. The entry `{"type": "self"}` allows it to spawn copies of itself. A roster may contain at most one such entry.

*I need eight researchers working at once. Do I list the researcher eight times?*
No. One entry is enough, because the coordinator can spawn several copies of any rostered agent. The ceiling of 20 counts unique agents on the roster, not copies. A separate limit allows at most 25 child threads per session, idle ones included, where a thread is the context-isolated event stream in which an agent runs.

*Which entry form adds an advisor?*
None of them. An advisor, which the agent consults mid-turn, is set through its own `advisor` member of the `multiagent` block, in the form `advisor: {"type": "enabled", "model": ...}`. It sits next to `subagents` and does not belong in `predefined_agents`. Advisor models are not available on Amazon Bedrock.